**Drawing a dependency graph for Claude Managed Agents: which way does the arrow run between agents and sessions?**

The session depends on the agent. In Claude Managed Agents (beta header `managed-agents-2026-04-01`), a session needs an agent that already exists, so `POST /v1/agents` always happens before `POST /v1/sessions`. The agent is the definition that carries `model`, `system` and `tools`. Creating it returns an ID, and the session request refers to that ID in its `agent` field:

```
POST /v1/agents    -> { "id": "agent_abc123", ... }
POST /v1/sessions  with "agent": "agent_abc123"
```

A session can adjust those settings for itself through the `agent_with_overrides` form of `agent`, but that doesn't change the order. Creating the agent remains the required first step.